**I let the Anthropic SDK handle paging for usage analytics, so expired cursors aren't my problem, right?**

They still can be. An SDK iterator can surface HTTP 410 just as a curl loop can. On the beta Usage and Cost Analytics endpoints (`/v1/organizations/analytics/usage` and `/v1/organizations/analytics/cost`), that status means the underlying data refreshed while you were paging, and the refresh expired the cursor that pointed to your next page.

There's no resuming from that cursor. Begin the query again from the first page, which in an SDK means starting a new iteration and with curl means resending the request without `page`. If your export has been collecting rows along the way, clear them before the restart so that the early pages aren't counted twice.